**Surfacing a Claude Code plugin as a skill without a `skills/` folder**

Plugin authors did not need a `skills/` subdirectory for their plugin to show up as a skill once Claude Code 2.1.142 arrived on May 14, 2026. For plugins lacking that subdirectory, the thing that caused them to be surfaced this way was a `SKILL.md` file placed at the top level of the plugin.